A nonprofit's grant writer finished her busy season and no longer needs extra capacity in Claude. Omar, the finance lead, wants to step her down a level on their annual Claude Team plan and expects some money back this month.

Moving a member from a Premium seat to a Standard seat is done in Organization settings > Members, where an Admin or above opens the dropdown under Tier and selects "Standard." The member ends up with lower usage limits, since higher limits are what Premium adds to Standard.

Omar should adjust his expectations about timing. A Premium-to-Standard move takes effect at the next renewal, and on an annual plan like this one that means the annual renewal date. There is no prorated refund at the time the change is submitted.